`@Image1`, `@Audio1` and `@Video1` are reference labels that the `quickdesign` skill tells Claude to use in generation prompts. Alongside the labels, Claude should pass every relevant photo as its own reference, which works because both `nano-banana-2` (image edit) and Seedance 2.0 R2V (video) accept multiple `--reference-image` flags. If a user uploads a product from two angles, both photos go in as references. The skill calls describing the second angle in prose a regression.